`client.beta.messages.tool_runner()` is the Anthropic Python SDK helper, in the beta namespace, that handles tool calls automatically. Its `tools` argument takes functions decorated with `@beta_tool`, which builds a tool schema from a signature and docstring. The returned runner is iterated with a `for` loop.

```python
from anthropic import Anthropic, beta_tool

client = Anthropic()


@beta_tool
def get_weather(location: str) -> str:
    """Get the weather for a given location.

    Args:
        location: The city and state, for example, San Francisco, CA
    """
    return "Sunny"


runner = client.beta.messages.tool_runner(
    max_tokens=1024,
    model="claude-opus-5-6",
    tools=[get_weather],
    messages=[{"role": "user", "content": "What is the weather in SF?"}],
)
for message in runner:
    print(message)
```